**New to OAuth security. Linked billing mentions a "code verifier." What is it for, and where is it supposed to live while the customer is away approving?**

The PKCE code verifier is a random secret that proves your back end started this approval. In Linked billing (Claude Platform OAuth beta), your back end creates it, along with a `state` value, when the customer clicks the "Link your Claude organization" button. In Python:

```python
import secrets

state = secrets.token_urlsafe(32)
code_verifier = secrets.token_urlsafe(64)
```

Store both on your back end, tied to the browser session and to the customer's record. You need them when the browser returns: the callback's `state` must match the stored one, and the verifier goes with the code in the code exchange.